An end-to-end accuracy of 81%, up from 71%, and an average Mean Reciprocal Rank (MRR) of 0.87, up from 0.74, were the results of making targeted improvements to a basic Retrieval Augmented Generation (RAG) pipeline. Those numbers belong to one model pairing, with Claude 3.5 Sonnet judging and Claude 3 Haiku generating. Current models will produce different absolute figures. Anthropic published the results as the recorded run of its Claude Cookbook RAG guide on July 2, 2024.